**Troubleshooting: `401 Authentication failed` when an AKS pod exchanges an Entra token for Claude API access**

Workload Identity Federation (WIF) lets an Azure workload trade a Microsoft Entra ID token for a short-lived Anthropic access token. With Entra Workload Identity on Azure Kubernetes Service (AKS), test the setup by running the exchange from inside a labeled pod.

*Healthy result.* `POST /v1/oauth/token` answers `200`. The body holds an `access_token` that begins with `sk-ant-oat01-` and an `expires_in` value counted in seconds.

*Failure.* The call answers `401` with an `authentication_error` whose message is `Authentication failed`. That response is opaque, so the cause has to be found elsewhere. Open the authentication history page in the Claude Console (`platform.claude.com/keys/workload-identity?tab=history`) and read the deny reason. After that, decode the token that Entra issued and compare its claims with the Anthropic configuration, which consists of a federation issuer (the record of who signs tokens) and a federation rule (the conditions a token must meet).

Four Azure-side causes are the most common:

1. **The issuer differs.** The registered `issuer_url` is not identical to the token's `iss` claim.
2. **The token lives too long.** A tenant token-lifetime policy or Continuous Access Evaluation (CAE) can stretch the `client_credentials` token beyond 7,500 seconds. Exchanges keep failing until `max_jwt_lifetime_seconds` on the issuer is raised.
3. **The audience differs.** The rule's `audience` is not identical to the token's `aud` claim.
4. **A claim name is wrong.** When a rule matches on a claim that is absent from the token, the rule can never pass.

Correct the mismatched value in the issuer or the rule, then repeat the exchange from the same labeled pod and look for the `200`.